A caller who wants the newest version of a Plugin does not need that version's ID. In the Plugins API of the Claude API (Claude Enterprise organizations only), the literal word `latest` can stand at the end of the path:

```
GET /v1/organizations/plugins/plugin_01JyHfbRkZvD1gW7oTqXc3Ne/versions/latest
```

For a specific version, an ID starting with `pluginver_` goes in that position instead. That last segment is the `version` path parameter of the Get Plugin Version endpoint, and the earlier ID starting with `plugin_` is its `plugin_id` path parameter.